**Q: Can Claude Code repeat a task on a timer? I want something to check my open PRs every few minutes while I work.**

Yes, use `/loop`, a bundled skill that ships with the Claude Code CLI. It schedules a recurring task locally, on your own machine, for up to 3 days at a time. The pattern is `/loop <interval> /<command>`. The Claude Code team runs these loops, among others:

```
/loop 5m /babysit         # auto-address review, rebase, shepherd PRs
/loop 30m /slack-feedback # auto put up PRs for Slack feedback
/loop 1h /pr-pruner       # close out stale PRs
```

The first one is closest to what you describe: it fires every 5 minutes and tends pull requests. Run `/help` to see which commands are available in your own session.